Every minute, a cron job at a bike-share operator gathers new rider complaints and fires them all at the Claude API in parallel for categorizing. A typical run has 40 complaints, and the logs show rate limit errors even though the developer budgeted for 60 requests per minute (RPM).

The per-minute total is not the only thing that counts. Claude API rate limits can be hit over shorter intervals than the stated period: a rate of 60 RPM might be enforced as 1 request per second. A short burst can exceed the limit and trigger rate limit errors while the count for the minute is still under 60.

The fix is pacing. The job should spread its 40 calls across the minute, at about one per second or slower, instead of releasing them in the same instant.